Two colleagues building a language-learning app share a setup script that signs in to the Claude API with the `ant` CLI and asks for the right to administer their organization. One of them receives that right and the other doesn't, although the command is identical.

What a login token may do is set by its OAuth scopes. Privileged scopes, such as `org:admin` for organization-administration endpoints, have two conditions. They are not in the default scope set of `ant auth login`, so the login must request them explicitly. The server also grants a privileged scope only if the user's role actually has it, so asking is not enough.

On `ant` 1.39.0 or later, the request looks like this:

```sh
ant auth login --profile admin --admin --base-url https://api.anthropic.com
```

Each colleague can then run `ant auth status` to see what the active token carries.